**Q: My inbox is full of receipts and I'm curious whether the email agent demo has a design for expense tracking. What's in it?**

It does, as the Financial Dashboard example in the demo's UI State and Components Specification (anthropics/claude-agent-sdk-demos). That is a design spec, not proof of a shipped feature. The state ID is `financial_dashboard`, with this initial state:

```typescript
{ expenses: [], income: [], categories: {}, monthlyTotals: {} }
```

Three components display it: `spending-chart.tsx` (line/bar chart of monthly expenses), `category-breakdown.tsx` (pie chart by category) and `transaction-table.tsx` (sortable table). The actions `add-expense.ts`, `categorize-expense.ts` and `export-financial-data.ts` add an expense manually, re-categorize one, and export to CSV. A listener, `finance-email-tracker.ts`, extracts data automatically from receipts and invoices.